When a job is marked complete in Jobber, Housecall Pro or ServiceTitan, the customer can be sent a link for leaving a review, with Zapier carrying out the step. The stated aim is to bring the business more Google reviews. This task is handled by `google-reviews`, one of the six components in the Claude marketplace plugin Zapier for Home Services.